**Worked Example: Erratic Events in an Embedded Zoom Meeting**

Suppose a developer embeds Zoom meetings with the Meeting SDK's Web Client View. Joining works, but one handler sometimes fires twice and another sometimes never fires. She opens the Web Client View preflight runbook in the Zoom plugin from Anthropic's knowledge-work-plugins repository.

The runbook's fast decision tree has a branch for random event behavior. It points to listeners that were attached multiple times or detached too early, so she examines when her listeners are added and removed.

She starts with attachment. In the runbook's lifecycle order, event handlers are registered in the first step, together with SDK initialization. Authentication of the SDK session or token comes second, joining or starting the meeting or webinar with role-appropriate credentials comes third, and handling in-meeting events and network/media state updates comes fourth. She checks whether her app registers the same handlers again at some later point.

Removal is next. The runbook's cleanup step says to remove listeners and subscriptions during component or app teardown, and to leave the meeting and release SDK resources cleanly. She looks for any listener removed before teardown. The same step tells her to re-check quarterly version enforcement windows before she releases an update.

Last, she reviews the handlers themselves. The runbook asks that callback, promise and event handlers be idempotent, so that a repeated call does not produce a duplicate action. It also asks her to handle reconnect and waiting-room transitions explicitly, and to correlate meeting or session state changes with each participant's identity and role.